**Q: My understanding is that Cursor's cloud agents all share one big remote machine and only write code, leaving the testing to a human. Is that how it works?**

No, on both counts. As described for Alexi Robbins's Code with Claude session in San Francisco, Cursor gave each cloud agent a separate, isolated VM (virtual machine). The purpose was to let an agent do more than write code: it can also spin up browsers and test its own changes. The agents then deliver merge-ready pull requests (PRs), and they do this work in parallel. The session description contrasts this with local agents, which it says can't verify their own work and bottleneck at one or two tasks at a time.